Top 8 for more than 30 leads, top 5 for 11–30 leads, and everyone when there are 10 or fewer: these cutoffs set the length of a call list sorted from highest composite score to lowest. An owner reading the list sees each lead's name, company and score, along with a talking point of one paragraph and a summary of the last activity. Leads whose engagement signals are all older than 30 days carry a flag marking the signals stale and advising cold outreach. The rules come from lead-triage, a skill in Anthropic's small-business plugin.